The administrator at an insurance brokerage wants presentations to show a plain link to a clip, with no player running on the slide. In Claude Desktop on third-party (3P) 20.3155.0 or later, decks made with Slides can play YouTube, Vimeo, Loom, and Google Drive videos from a pasted link, and videos are on by default. One key turns them off:

```json
{
  "artifactsEmbeddedVideosEnabled": false
}
```

With `artifactsEmbeddedVideosEnabled` set to `false`, a slide links to the video instead of playing it.

The order of the rollout matters. He must update the devices to Claude Desktop 20.3155.0 or later first and set the key afterward, because an earlier version doesn't recognize the key.